# Incident review: a system prompt release broke running Claude conversations

**Summary.** A release of our assistant, which runs on `claude-sonnet-5-5` through the Claude API, rewrote the `system` prompt for every conversation, including those in progress. Those conversations began returning a 400 saying that a `thinking` block was bound to a different conversation. The model has preserved thinking, so content before a thinking block must stay as it was when Claude produced the block.

**Locating the cause.** This error can name the change, and ours named `system`. To find the responsible code, we ran `claude update`, opened Claude Code in the repository, and ran `/claude-api preserved-thinking-migration`. A manual search was the fallback.

**Mitigation.** We set `thinking.block_binding.prefix_mismatch_behavior` to `"drop_block"` with the beta header `anthropic-beta: thinking-binding-controls-2026-08-01`. Our first patch sent it on one request only, and the errors came back, because the API keeps no memory of the setting between requests. We now send it on every later request and save it alongside each affected conversation, since a stored history still holds the change after the code is fixed.

**Rollback, considered.** A recent change can be undone. Restoring the old prompt would have made the thinking from before the release valid again. Thinking produced after the release would then have failed, leaving us to remove it or keep sending `"drop_block"`. We did not roll back.

**Actions toward append-only behavior.**

1. Stop rewriting `system` mid-conversation. Otherwise new conversations can hit the error too.
2. Deliver new instructions as an update at the end of the conversation.
3. Keep sending each running conversation the `system` and `tools` from its last successful request.